**Q: I assume Claude in Excel just glances at the tab I have open and guesses at the rest. Can I trust its explanation of a multi-sheet model?**

That assumption is mistaken. When you ask Claude for Excel about a workbook, it doesn't guess. It reads all the sheets first and then explains how they connect, which prevents the errors that come from incomplete context.

Claude Academy's HR headcount planning tutorial shows the order of work. The model there has four sheets (Assumptions, Headcount, Compensation and Summary), and Claude read all four before describing how data moves between them. Claude for Excel works as a sidebar with access to every tab, every formula and every relationship between cells, and it is available on all paid plans.